`cargo add anthropic --features admin` is the required setup step for using the Claude Admin API (organization management) from the Rust SDK. After it, `client.beta().organization().users().list(UserListParams::new().limit(10))` lists the members of an Anthropic organization. What follows the call decides how much comes back: `.await` returns a single page, and `.auto_pager()` pages automatically. The Admin API ships in SDK releases from August 26, 2026 on.

```rust
client.beta().organization().users().list(UserListParams::new().limit(10)).auto_pager()
```